**I'm an org Owner reviewing our move from claude.ai/design to Claude. Some failed design systems just say "Private." Shouldn't I be able to see whose they are?**

Being an Owner doesn't reveal them. When a design system can't move from standalone Claude Design to Claude, the move results list it with a short reason, but any design system you can't open appears as "Private," without a name or owner. That holds for Owners as well, so ask the people in your organization to check their own design systems. Problems with files or size can be fixed by anyone who can edit the design system, and someone without edit access should ask its owner.